The LogRocket plugin for Claude Code provides six tools. They are `list_organizations`, `list_projects`, `use_logrocket`, `find_sessions`, `watch_sessions` and `build_metric`. Together they let Claude Code discover a user's LogRocket resources, answer broad natural language queries, filter and examine sessions, and query analytics data directly.